The operations director of a furniture maker wants everything her staff builds with Claude to circulate among colleagues only. She switched off public links and assumed the job was done. On Claude Team and Enterprise plans, two separate settings in Organization settings > Artifacts let artifacts out, and both need to be off:

- External sharing, which allows sharing with anyone who has the link
- Email invitations outside your organization, which allows inviting specific outside people by email

Her company is on Team, where the email setting is on by default, so it deserves a check. One gap remains even with both off: any artifact that was individually approved through "Allow external sharing" can still be shared by link.